A freelance developer wants to know whether her new skill makes tasks slower or more token-hungry than running without it. She assumes the numbers can be looked up afterwards.

They can't, according to the skill-creator skill in Anthropic's claude-plugins-official repository. Each test run is carried out by a subagent, and when it completes, a notification arrives containing `total_tokens` and `duration_ms`. That data isn't persisted elsewhere, so the notification is the only opportunity to capture it. The skill tells Claude to save it immediately to `timing.json` in the run directory, in this shape:

```json
{
  "total_tokens": 84852,
  "duration_ms": 23332,
  "total_duration_seconds": 23.3
}
```

With several runs finishing at different moments, Claude is told to process each notification as it arrives rather than trying to batch them.